Follow-up questions in a homework-help app go through a lighter code path than the first turn that needs special tools. That path sends a fixed list containing a single beta header, `inline-tools-2026-09-15`. Earlier in the conversation, the app had defined an Anthropic server tool by value, and that tool's dated type requires a beta header of its own.

The fixed list is incomplete. On the Messages API, `inline-tools-2026-09-15` enables defining tools in a `tool_addition` block, a beta feature, but it doesn't stand in for a dated tool type's own header. Once such a server tool has been defined in a message, its header has to go on every later request in that conversation, not only on the request that introduced it.

The developer can store the required headers with the conversation and pass all of them in the Python SDK's `betas` list on each `client.beta.messages.create` call.